An administrator on a Team or Enterprise plan may ask whether connecting work tools to the "Ask Your Org" project causes Anthropic to build an index of company content for answering questions. It does not: for serving queries, Anthropic's systems hold no index of data from connected services. Results come from MCP calls instead. Claude enterprise search refers to this design as no external indexing.